**Whenever I say "open a PR" in Claude Code, I'd like Claude to already know which branch I'm on. Could a mod add that automatically, even though I sometimes work in folders that aren't git repos?**

Yes. A `prompt.submit` hook can look up the branch and add it to `context`, which only Claude reads:

```javascript
on('prompt.submit', async ($, e, next) => {
  if (!/\bPR\b|pull request/i.test(e.text)) return next(e)
  const git = await $.process.run(['git', 'branch', '--show-current'])
  if (git.exitCode !== 0) return next(e)
  return next({ ...e, context: [...(e.context ?? []), 'Current branch: ' + git.stdout.trim()] })
})
```

Prompts that don't mention a pull request pass through as they are. Outside a git repository the command fails, and the `exitCode` check sends the prompt on unchanged. For a prompt such as `open a PR for this change`, your message looks the same in the transcript, while Claude also reads a line such as `Current branch: feature/auth`.